**Q: I'm brand new to Claude Managed Agents and writing PHP. What's the least I have to do to get something running?**

Two calls, in order. First create an agent, the reusable, versioned object that holds the model, system prompt and tools. Then start a session that points at that agent. Both live under the SDK's `beta` namespace, and the session also takes the ID of an environment created earlier with `$client->beta->environments->create()`.

```php
$agent = $client->beta->agents->create(
    name: 'Coding Assistant',
    model: 'claude-opus-5-6',
    system: 'You are a helpful coding assistant.',
);

$session = $client->beta->sessions->create(
    agent: $agent->id,
    environmentID: $environment->id,
);
```

A session needs an agent that already exists, so the order can't be reversed. Agents persist: create yours once during setup, store its ID, and reuse that ID for each new session instead of calling `agents->create` in the request path.